Turning a general-purpose Claude agent into a specialist means handing it what a domain expert knows: the workflows to follow, the context around the task, and the best practices that apply. On Claude Platform, the feature that carries this knowledge is Agent Skills. Skills are filesystem-based, and they are built for reuse instead of being written for a single occasion.